**When to use a Claude limit reset**

A limit reset is an occasional offer for eligible Claude plans that restores usage, and it can be used without first reaching a limit. The user chooses the moment, whether or not a five-hour or weekly limit has been hit. One warning applies: using a limit reset is final. After it has been applied, it can't be undone.